Sam works solo on an open-source library and lets Claude Code run in auto mode with Code Mode on, the experimental feature in which Claude writes JavaScript that makes tool calls. He's happy for edits and tests to flow freely, but he wants a say before anything is pushed.

An `ask` permission rule gives him a prompt for a specific command, in auto mode or `bypassPermissions` mode. For commands that start with `git push`, he saves this in `~/.claude/settings.json`:

```json
{
  "permissions": {
    "ask": ["Bash(git push *)"]
  }
}
```

He is prompted only for the forms of the command that the rule matches. To test it safely, Sam starts a new auto mode session in a repository with no remote, asks Claude to run `git push origin main`, and confirms that the prompt appears.